On Monday a pipeline gives Claude write access to `acme/web`; on Tuesday a teammate takes that entry out in claude.ai. Tuesday's version is what the Claude Tag Bundle now holds, because the later change wins and no lock exists for a Bundle's GitHub repository lists. Any pipeline that manages those write access and read-only lists through the Claude Tag API, a beta restricted to Claude Enterprise organizations, is exposed to this kind of override.